**What AI Fluency Means in Claude Academy's Foundations Course**

Claude Academy's course "AI Fluency: Framework & Foundations" takes collaboration between people and AI as its subject. Understanding AI as a technology is not the whole aim. The course concentrates on how a person develops a meaningful working relationship with AI systems.

The term at the center of the course is AI Fluency, which it defines as the ability to collaborate with AI in ways that are effective, efficient, ethical, and safe. All four qualities belong to the definition. A person who gets useful results quickly has shown effectiveness and efficiency, but the definition also asks that the work be done ethically and safely.

To develop that ability, the course teaches the AI Fluency Framework. The framework rests on four core competencies: Delegation, Description, Discernment, and Diligence. Each name begins with the same letter, and the set is known as the "4Ds."

A framework was chosen over a list of techniques because the course is meant to last. Simple tips and tricks for working with AI are temporary, and the course sets out to go beyond them. Its stated goal is for learners to build skills that stay relevant while AI technology continues to evolve.

The opening lesson, "Introduction to AI Fluency," presents these ideas in a four-minute video with a summary and transcript, followed by a short exercise and three reflection questions about the learner's own experience with AI.